Logs for a parking app's support bot stopped filling up right after a developer turned on data sharing for Claude Opus 5.6. The bot runs on Claude Models on Google Cloud (Google managed), and the `setPublisherModelConfig` request had been sent with no `updateMask` field. Without it, the request replaces your other settings for the model, such as logging.

`updateMask` names the setting being changed and so protects the rest:

| Change | `updateMask` value |
| --- | --- |
| Turning on data sharing | `dataSharingEnabledProvider` |
| Changing logging | `loggingConfig` |

The repair carries the same risk in reverse. When the developer restores logging, the request needs `updateMask` set to `loggingConfig` to keep data sharing on. Data sharing is a separate setting that gives Anthropic access to prompts to the model and its responses, and Claude Opus 5.6 returns 403 errors without it unless the project is approved for zero data retention.